**Sample `messages` array: tool call followed by a system message**

*JSON please. One tool call, one mid-conversation system message, accepted by the Claude Messages API.*

```json
[
  { "role": "user", "content": "Run the test suite and fix any failures." },
  {
    "role": "assistant",
    "content": [{ "type": "tool_use", "id": "toolu_01", "name": "run_tests", "input": {} }]
  },
  {
    "role": "user",
    "content": [
      { "type": "tool_result", "tool_use_id": "toolu_01", "content": "12 passed, 0 failed" }
    ]
  },
  {
    "role": "system",
    "content": "The user sent the following message while you were working: also update the changelog before you finish."
  }
]
```

The sequence has four steps: the request, the assistant's `tool_use`, the `user` turn whose `tool_result` answers `toolu_01`, and finally the system message. Swapping the last two produces a 400 error. This system message relays something the end user typed mid-task. Claude Sonnet 5.5 and Claude Haiku 5.5 might ignore a relay in that position, so on those models the user's words go in a `text` block after the last `tool_result`.